`startRecordingWithFallback` is an example function in the Zoom plugin's Meeting SDK Bot (Linux) guide (anthropics/knowledge-work-plugins) that checks each recording method for `SDKERR_SUCCESS` before starting it. The pairs are `CanStartRawRecording()` with `StartRawRecording()`, `CanStartRecording(true)` with `StartRecording()`, and `CanStartCloudRecording()` with `StartCloudRecording()`. The local call takes a timestamp and a file path. Here `ctrl` is the `IMeetingRecordingController`:

```cpp
if (ctrl->CanStartRecording(true) == SDKERR_SUCCESS) {
    SDKError err = ctrl->StartRecording(
        chrono::system_clock::now(),
        "/tmp/bot_recording.mp4"
    );
    if (err == SDKERR_SUCCESS) {
        cout << "[RECORDING] Using local recording" << endl;
        return;
    }
}
```